**Just curious: was RileyBot's choice of Anthropic purely a technical call, or did values come into it?**

Values came into it. Anthropic's case study on RileyBot, the Claude-powered learning assistant for K-12 students, describes the ethical alignment between the two organizations as crucial for the partnership. RileyBot's architect, Adam Webster, said, "As soon as I spoke to someone at Anthropic, I felt our missions were aligned." What he noticed was a sense of "we want to be careful and do good." Webster called that attitude "super important when you're talking about education and children."